# Configuration review: the local Microsoft 365 connector

This checklist is for reviewing an administrator's setup of the local Microsoft 365 connector in Claude Desktop on third-party inference. The local connector is built into the desktop app and runs on each user's device, so no Microsoft 365 data or tokens go through Anthropic's infrastructure. Content that Claude reads still enters the conversation, which is sent to the organization's inference provider.

**Identity.** The connector is set up with the organization's `tenantId` and `clientId`. Confirm that both are present.

**Read and write access.** The `scope` and `toolPolicy` settings choose what Claude can read and write. Write actions cover sending mail, managing drafts and calendar events, working with files, and sending Teams messages. They are available only as far as the write scopes approved in Microsoft Entra allow, so review the Entra approvals alongside the configuration. The same dependency holds for the remote connector hosted by Anthropic, where the write scopes sit on Anthropic's connector app.

**Sensitivity labels.** To block content by Microsoft Purview sensitivity label, list the labels in `sensitivityLabels`. That list governs the local connector alone. The remote connector goes by the labels that a Claude Enterprise organization blocks for the tenant.

**Sign-in and tokens.** `microsoftAuthBroker` chooses how users sign in. Review token storage and sign-out behavior too, including the `continuousAccessEvaluation` setting.

**Oversight.** Administrators can audit the local connector's tool calls.